**What host do I call to read a session thread on Bedrock?**

*I know the path for getting a Managed Agents thread on Amazon Bedrock, but what goes in front of it? Is there one global address?*

The host is regional, with your AWS region in the hostname. For the Get Session Thread (Amazon Bedrock) endpoint in the Claude API's beta Managed Agents interface, the full URL looks like this:

```
https://bedrock.$AWS_REGION.amazonaws.com/anthropic/v1/sessions/$SESSION_ID/threads/$THREAD_ID
```

Here `$AWS_REGION` is the region you are calling, `$SESSION_ID` identifies the session, and `$THREAD_ID` identifies the thread. The part after the host is the endpoint's GET path, which starts with `/anthropic/v1/sessions/`.